**Question:** I set a `/goal` in Claude Code, left a long background job running and walked away. When I came back, Claude had checked in a few times and then gone quiet. Is something broken?

**Answer:** That matches a limit introduced in Claude Code 2.1.246. The release changed `/goal` so that an idle session starts at most three check-ins on long-running background work per goal. After the third, the idle session starts no more on its own.

The count is not permanent. Your next message allows three more check-ins, so sending a message to the session lets Claude resume checking on the background work, again up to three times.